Seven correct answers for $5.01, or 25 correct for $0.40: Anthropic got both results from Claude Sonnet 5 on the same 25 questions, and saw the same pattern with Claude Opus 5. The questions asked for group-bys, sums, filtered counts and a date filter over a CSV of 1,862 rows, with no prompt caching. The expensive run pasted the table, adding around 91,000 input tokens to each request. The perfect run, costing about one twelfth as much, uploaded the CSV with the Files API and had the model query it using code execution.